**Why `denyRead` also stops writes on the network in srt**

A write request still receives a response. Anthropic Sandbox Runtime (srt) accounts for this: `denyRead` and `askRead` extend to writes, and `allowWrite` includes reads. Only a bodiless `GET` or `HEAD` counts as a read; everything else is treated as a write. These lists under `network` follow the naming and syntax of the filesystem lists and are srt's rules on requests.